A new hire on a city-transit trip-planner team is asked to explain how stored conversations and encryption keys work for their Claude setup. She reads Anthropic's pages on the subject, but they describe a different environment from the one the team uses, which is Google Cloud's Agent Platform.

The mismatch is expected. Her team uses Enterprise Frontier Safeguards (EFS), the beta feature that holds encrypted copies of covered prompts and responses in Cloud Storage buckets in the customer's Google Cloud project. Anthropic's other EFS pages describe the Claude Console. For Agent Platform, questions about storage, keys, Transcripts and Safety Cases go to the Anthropic account team, the same people who grant access and provide the setup guide. She sends her questions on those four topics to that team instead of adapting the Console material.